Claude Tag, the beta product that brings Claude into Slack, operates at the policy level at Medallion. The questions it answers there concern payer rules and process, not individual patients or providers. That scope keeps the workstream free of protected health information (PHI). Anthropic's article of September 14, 2026 reports this in explaining what made Medallion, a provider credentialing, licensing, and payer enrollment company, comfortable with the rollout.